`isSupportHDVideo()`, `isSupportVirtualBackground()` and `isSupportVideoProcessor()` are support checks on the media stream of the Zoom Video SDK for Web. The Zoom plugin's singleton hierarchy guide says to check feature support before using a feature, and it guards HD video, virtual background and video processors with these three calls:

```javascript
// HD Video
if (stream.isSupportHDVideo()) {
  await stream.startVideo({ hd: true });
}

// Virtual Background
if (stream.isSupportVirtualBackground()) {
  await stream.updateVirtualBackgroundImage('blur');
}

// Video Processor
if (stream.isSupportVideoProcessor()) {
  const processor = await stream.createProcessor(params);
  await stream.addProcessor(processor);
}
```